**I assumed Claude's prompt caching matches prompts that mean the same thing. I only added the current time to my system prompt and shuffled my tool list. Could that really break it?**

Either change can break it. Prompt caching on the Claude API does not match on meaning. Its significant latency and cost savings arrive only when the beginning of your prompt is byte-for-byte identical to that of a recent request. A timestamp interpolated into the system prompt alters those bytes, and a reordered tool does too. Editing an earlier message in the conversation is another common way to invalidate the cache. These invalidations can be silent, so you may not notice them right away. To find which part of a request changed, use cache diagnostics, the feature that compares a request with the previous one and reports where they diverged.